**Okay, so my Zoom Video SDK web app is misbehaving and I honestly don't know where to start. Is there some mapping from symptom to likely cause?**

There is a "Fast Decision Tree" in the Video SDK Web preflight runbook of the Zoom plugin for Claude, found in Anthropic's knowledge-work-plugins repository. It covers three symptoms. If the join fails immediately, the runbook points to an invalid or expired token or a session field mismatch; the session fields it names are `sessionName`, `userName` and role type. If media state is stuck, it points to a listener binding/order issue or a permission/device problem. If behavior becomes inconsistent after an update, it points to a version mismatch between the wrapper and the native SDK.